# Hooks modules and the shape of a hook in Claude Code mods

A mod is a Claude Code plugin whose entry file, the hooks module, is a JavaScript or TypeScript file that Claude Code calls into when events happen. Use Claude Code v2.1.287 or later for mods.

The hooks module exports a function named `register`. When the mod loads, Claude Code calls `register` and hands it a function named `on`. Every call to `on` attaches one event handler, called a hook, to the event whose name it gives. A minimal module in JavaScript looks like this:

```javascript
export function register(on) {
  on('tool.call', async ($, e, next) => {
    return next(e)
  })
}
```

Whatever the event, a hook receives three arguments in the same order:

- `$` is the mods API. It holds each method a mod can use to reach outside itself, grouped in namespaces such as `$.ui` and `$.command`.
- `e` is the event's input, delivered as plain data. For a tool call, that includes the tool's name and arguments.
- `next` is the next handler. Calling it forwards the event to the other mods and, after them, to Claude Code's own behavior, and it returns the result.

How a hook treats `next` decides what role it plays. The tutorial mod `first-mod`, which counts Claude's tool calls, shows three patterns. A hook that *observes* does its own work and returns `next(e)`, so everything continues as usual. A hook that *answers* returns a result of its own and never calls `next`. A hook that *rewrites* builds a modified copy of `e` and passes that copy to `next`. The module above is an observer that does nothing extra: the tool runs as it normally would.